**Q: What should my app do if the license check for Zoom's Custom UI mode on Windows fails?**

The check is `HasLicense()`, a method of the `ICustomizedUIMgr` interface in the Zoom Meeting SDK for Windows. The official SDK demo treats it as a hard gate and aborts when the result isn't `SDKERR_SUCCESS`:

```cpp
SDKError err = m_pCustomUIMgr->HasLicense();
if (err != SDKERR_SUCCESS) {
    // Demo aborts here
}
```

The Zoom plugin for Claude gives softer advice on its Custom UI architecture page. It says that in practice modern SDK licenses may include Custom UI by default, so it is safe to log a warning and continue when the check fails. If the license is truly missing, the SDK will return errors on the actual API calls.